The Synthflow plugin listing in the Claude marketplace gives four example prompts for working with the Synthflow voice-agent platform. One asks Claude to create a friendly inbound support assistant that greets callers and routes billing questions to a human. Another pulls the transcript and outcome of the last 10 calls and summarizes why people called. A third reads: "Review the last 100 calls for my Appointment Booking agent and flag anything that went wrong." The fourth audits the workspace for assistants with no phone number assigned and for numbers that are unused.